Narrowing a pull request review to test coverage and error handling takes two arguments separated by a space, `tests errors`. A review of code comments alone needs the single argument `comments`, and `simplify` simplifies code once it has passed review. Each of these follows the name of the PR Review Toolkit plugin's review command, so the full forms are `/pr-review-toolkit:review-pr tests errors`, `/pr-review-toolkit:review-pr comments` and `/pr-review-toolkit:review-pr simplify`.